**Q: Am I right that the metrics-review skill looks at whether a trend is speeding up, not just whether a number rose or fell?**

You are right. Rate of change, meaning whether a trend is accelerating or decelerating, is one of five points that the metrics-review skill in Anthropic's Product Management plugin applies to each key metric. The other four are the current value (what the metric is today), the trend (up, down or flat compared with the previous period, and over what timeframe), the comparison with the goal or target, and anomalies, which are sudden changes, spikes or drops. A metric that is still climbing but more slowly than before would show an upward trend and a decelerating rate of change.